**Q: "Hand off from the on-device model to Claude" sounds abstract to me. What would it look like in a real app using Apple's Foundation Models framework?**

Anthropic gave two illustrations when it announced its Swift package for the framework on June 8, 2026. In the first, a journaling app generates daily prompts on-device and then asks Claude to find threads across months of entries. In the second, a study app defines a term on-device and hands off to Claude when the student follows up with "why does this matter for everything else we've covered?" Both examples start with a step on Apple's on-device models and send the broader follow-on request to Claude.